**Q: Our audit of Claude Enterprise spend caps seems to be missing people. We read whatever the first response returns. What's wrong?**

The first response is one page of results, which may not be the whole organization. Both the Spend Limits API and the Usage and Cost Analytics API paginate with an opaque cursor, a marker for continuing to the next page that your code should not try to interpret. For any job that has to cover every member, pass an explicit `limit` and go through every page. Typical values are `limit=100` when listing effective spend limits or increase requests and `limit=1000` on the cost endpoint. Daily cost queries especially need this: with `time_bucket_width` set, each member has a row for every day with usage, and you only get each full series by reading all pages.